# Post-change review: one new route, two narrowed allow rules

A team running a Claude Enterprise MCP tunnel on Helm added a route for a metrics MCP server. (A route maps a name to an internal server, and the tunnel's proxy forwards traffic to it.) The new server lived at `203.0.113.20`, and the chart's egress policy was on. The change covered the new server and left the existing `docs` and `wiki` servers out of two lists.

**First finding: the allowed ranges.** The proxy allows the RFC 1918 private ranges by default, and the metrics address fell outside them. The engineer correctly chose the narrowest range covering it and put that range in `upstream.allowed_ips`. Once set, however, that list takes the place of the default. `docs` and `wiki` use private addresses, so their ranges had to be listed as well.

**Second finding: the egress policy.** With the policy on, a new server also belongs in `networkPolicy.egress.mcpServers`, a top-level chart value. The list had been empty, and the default rule allowed all pods in the release's namespace. That rule ends with the first entry, so `docs` and `wiki` needed entries in the same change.

**Common cause.** Proxy settings are shared by every route, so an edit made for one server has to retain whatever the others depend on.

**Corrections**

1. Under `gateway.config`, extend the `upstream` key that already exists. The dot in `upstream.allowed_ips` means that `allowed_ips` is nested inside `upstream`.
2. List the ranges for all three servers there.
3. Put all three servers in `networkPolicy.egress.mcpServers`.
4. Keep the routes themselves under `gateway.config.routes`.
5. Apply the change, then test the tunnel with a tool call to confirm that the route works.